Will some eval tasks be reserved for the final re-run? What total concurrency will be used? What if today's setup scores below the quality bar? Before comparing many speed changes to a Claude API workload, these three questions get answers alongside five numbered rules on the wait and its percentile, quality, cost per task, differences in seconds and ties. All eight points are fixed at the rule-writing step of a measured latency search, ahead of the first comparison.